Marcus, a product designer, asked for a change to a checkout button and wants to see how it looks on a phone. He has no Android handset at his desk, and he also worries that an assistant might launch devices unprompted and use up what his company has available.

The Revyl plugin for Claude lets Claude start and stop live iOS and Android cloud devices and capture screenshots of a running device to check a change. Its tools include `start_device_session`, `screenshot` and `stop_device_session`.

His worry is addressed in Revyl's Claude marketplace listing: "Starting a device uses your organization's device time, so Claude starts one only when you ask." Marcus therefore has to request the Android device himself. Once it is running, he can ask Claude for a screenshot to check the button, and then ask Claude to stop the device.